The "menu" approach is a design that Anthropic's guide "How to create Skills" (November 19, 2025) recommends for a Claude skill covering multiple distinct processes or options. In this design, the skill's main file, SKILL.md, describes what is available and uses relative paths to reference a separate file for each process or option. According to the guide, Claude then reads only the file relevant to the user's task and leaves the others untouched for that conversation.